**The `source` field of a Claude image block**

`source` is the object inside a Claude Messages API image block that tells the API how the picture is supplied. Its own `type` can be `"base64"`, in which case the encoded image travels inline in the request, or `"url"`, in which case the request carries a web address. Inline base64 suits a local file, and a URL suits an image that is already hosted online. As Python dictionaries, with `image_data` holding a base64 string:

```python
{"type": "base64", "media_type": "image/png", "data": image_data}
{"type": "url", "url": "https://example.com/image.png"}
```